Aisha builds mobile games alone and is comparing shortcuts for submitting her work. She asks whether the assistant is meant to add commentary between steps or take on side tasks, since she wants only the git work done.

The `/commit-push-pr` command in the commit-commands plugin, in Anthropic's anthropics/claude-plugins-official repository, addresses this in its final instruction to Claude:

"You have the capability to call multiple tools in a single response. You MUST do all of the above in a single message. Do not use any other tools or do anything else. Do not send any other text or messages besides these tool calls."

"All of the above" refers to the four preceding steps: creating a branch if on main, making a single commit, pushing to origin, and opening a pull request with `gh pr create`. The reply that the command asks for is one message made up of tool calls only.